A developer has inherited a Java web project built on Vaadin and needs to add a feature by the end of the week. She wants three things close at hand while she works with Claude: up-to-date framework documentation, exact details of the Java classes and methods, and a way to see whether someone has already published an add-on that does the job.

The Vaadin plugin, listed in the Claude plugin marketplace, is made for building Vaadin applications and covers all three. It provides lookups in current Vaadin documentation. It provides Java API lookups, which answer questions about the programming interface. It also searches Vaadin Directory for add-ons. With the plugin, she can check the documentation, confirm the API and look for an existing add-on as part of building the application. The listing is at claude.com/marketplace/plugins/vaadin.